**Facebook Ads Optimizer - Automations.app: From Audit to Plan**

Facebook Ads Optimizer - Automations.app is a plugin in the Claude marketplace for people who advertise on Facebook and Instagram. According to its listing, it does four things: it audits Facebook and Instagram ads, checks Meta Pixel and Conversions API, drafts creative, and plans read-only Meta Ads improvements. The plugin comes with 10 skills, all of them described as instruction-only.

Two of those skills deal with auditing and what follows from it. The first, `facebook-ads-account-audit`, works on exports from Meta/Facebook Ads Manager. It examines them for changes in performance, for problems in the funnel, and for priorities. The listing names three situations that call for it: CPA (cost per acquisition) is rising, ROAS (return on ad spend) is lower, or lead quality has weakened.

The second skill, `facebook-ads-action-plan`, takes a Meta Ads audit as its starting point and converts it into a prioritized action plan. That plan is review-only, which matches the read-only character of the improvements that the plugin plans. It carries four kinds of content:

- evidence
- decision thresholds
- owners
- next checks

The two skills differ in what they start from and what they produce. `facebook-ads-account-audit` begins with Ads Manager exports and produces a diagnosis, while `facebook-ads-action-plan` begins with an audit and produces a ranked plan for someone to review.